A genealogy service wants the model to read a family's whole collection of transcribed letters, about 600k tokens, and trace who moved where. On Claude Opus 4.5 the collection didn't fit, so the developer built a pipeline that cuts it into pieces and stitches the answers together.

The constraint was the context window, the number of tokens the model can hold for a request. It is 200k tokens on Claude Opus 4.5 and Claude Opus 4.1. On Claude Opus 5.6 it is 1M tokens, and no beta header is needed to get it.

Before dropping the pipeline, the developer should recount the letters. The same text can take up to about 35 percent more tokens on Claude Opus 5.6 than on those two models. At that upper figure, 600k becomes about 810k, which still fits in the 1M window.